Plain text versus custom content is the choice to make for each RAG chunk, a piece of text returned by retrieval in retrieval-augmented generation, when using citations on the Claude API. Put each chunk in its own plain text document and Claude can cite particular sentences within it. Put the chunks in one or more custom content documents and no further chunking occurs, which also lets you customize any additional chunking yourself.